Rafael writes instructions for an internal sales assistant and is unsure whether prescribing fixed headings is worth the trouble. He would like to see the same briefing produced with and without a required layout.

He can try that in the Account Intelligence breakout of Anthropic's `anthropics/agent-sdk-workshop` repository, an exercise that builds an agent to brief account executives before renewal calls. The agent's starting system prompt, meaning its standing instructions, says "don't just summarize the data, interpret it." It also includes an output template with four parts: HEALTH/SIGNALS/RISKS/PLAY. One suggested experiment is to remove that template and see whether the output gets muddier. Rafael runs `./workshop breakout account-intelligence`, requests a briefing on one of the mock accounts, takes the template out of the prompt, and requests the same briefing again to compare the two.